To learn about the 4D Framework on Claude Academy in the context of creative work, a learner can open the course "AI Fluency for creative work". A lesson named "The 4D Framework" follows "The production lens" and precedes "Description and Discernment". The heading that this lesson sits under, as its only lesson, is "The AI Fluency Framework".